**Will a client with no key always fail?**

*In code review I flagged `AnthropicClient client = new();` because neither `ApiKey` nor `AuthToken` is set anywhere, env vars included. The author says it works. Who's right?*

The author can be right. What the Claude API requires is a credential, and those two properties are only one way of providing it. The Anthropic C# SDK's client can also find a credential from a CLI sign-in or from Workload Identity Federation, and in either case `ApiKey` and `AuthToken` may stay unset. Your concern applies wherever neither of those is available: a call made with no credential at all gets a 401 error from the API. The useful review question is which credential exists in each environment where the code runs.